A greeting served over stateless streamable HTTP on port 9000 is all that the test server for Claude Platform MCP tunnels (research preview) provides. In Python, an `MCPServer` from `mcp.server` registers one function:

```python
@mcp.tool()
def hello(name: str = "world") -> str:
    """Say hello to someone."""
    return f"Hello, {name}!"


if __name__ == "__main__":
    mcp.run(transport="streamable-http", host="0.0.0.0", port=9000, stateless_http=True)
```

The script reaches `/app` from ConfigMap `hello-mcp-src`, and the `mcp` dependency is installed at startup:

```yaml
image: python:3.13-slim
command: ["sh", "-c", "pip install --quiet mcp && python /app/hello_server.py"]
```

This Deployment is named `hello-mcp`.